# Checklist: which `ant` CLI version does your project need?

Three version thresholds apply to `ant apply`, the command that creates and updates Claude API resources from files kept in your repository. Check your files against this table, then use the highest version that applies wherever the command runs.

| Your project contains | Minimum CLI version |
|---|---|
| Any use of `ant apply` | 1.30.0 |
| A vault file | 1.34.0 |
| A path under `multiagent.subagents.predefined_agents` or `multiagent.workflows.predefined_agents` | 1.40.0 |

**Baseline.** The command handles six kinds: agents, environments, skills, memory stores, deployments, and vaults. Keeping them as files means that they are reviewed the way code is.

**Is there a `vaults/` directory?** A vault is declared there in YAML and has very little to configure: `display_name`, plus `metadata` if you want it.

```yaml
display_name: Review team vault
```

If someone writes the vault as Markdown and adds a paragraph under the frontmatter, `ant apply` refuses the file, because a vault has no text field to receive prose.

**Does an agent list another agent by path?** Search the agent files for `predefined_agents`. This lead agent, which delegates to the agent in `reviewer.md` beside it, raises the requirement to 1.40.0:

```markdown
---
name: Engineering lead
model: claude-opus-5-6
multiagent:
  type: multiagent_20261001
  subagents:
    type: enabled
    predefined_agents:
      - ./reviewer.md
---

You coordinate engineering work. Delegate code review to the reviewer.
```

**Final check.** `ant apply .` applies the whole directory in one run, so compare every file in it with the table. After the run, the lockfile `claude-lock.json` lists an entry for every file in the project.